**Q: My UI has nothing useful to show while subagents work. Is there some short "here's what it's doing" line I can display from the TypeScript Agent SDK?**

Turn on `agentProgressSummaries` in the `query()` options. It is a boolean that defaults to `false`. When it is `true`, one-line progress summaries are generated for subagents and forwarded on `task_progress` events, in the `summary` field.

```typescript
import { query } from "@anthropic-ai/claude-agent-sdk";

for await (const message of query({
  prompt: "Review this codebase using subagents",
  options: { agentProgressSummaries: true },
})) {
  console.log(message);
}
```

The option applies to foreground and background subagents alike, so one setting covers both kinds. If you need a subagent's text and thinking blocks instead of a single line, the separate `forwardSubagentText` option forwards those.